**GitLab devs and Claude: internal tools? Data work?**

Both appear in Anthropic's case study on GitLab's use of Claude Enterprise. For internal tool development, GitLab developers used Claude to create small applications and scripts, which introduced new automation into their workflows. For data analysis, GitLab teams uploaded reports to Claude, asked questions about them and gained insights from the data. Gaining deeper data insights was one of the goals GitLab had when it adopted Claude for Work, along with creating high-quality content and accelerating sales cycles.